Five technicians at an elevator-maintenance firm type questions into a shop tool that a supervisor wired up with his personal key. One message gets flagged, the record points to the supervisor's account, and he says he never wrote it.

He may well be right. The Safety Cases API, in beta as part of the Compliance API, returns the flagged messages listed in a Safety Case (Anthropic's record for a team to investigate), with the recorded sender in `actor`. On Claude Platform, a personal key or a user's sign-in produces a `user_actor`, which identifies the account and not the person who wrote the prompt.

Finding the author takes the firm's own logs of message IDs. If the tool records each message's ID, such as `msg_01XFDUDYJgAACzvnptvVoYEL`, next to the technician using it, the developer can look up the `message_id` from the read's `details` and get the name.